**Four mistaken assumptions about Claude vision support, corrected**

Vision is the feature that lets Claude interpret images. The beliefs below tend to surface when a deployment is being planned.

**"Image input has to be enabled before the first request."** Vision is always on. That holds for the Messages API and equally for Claude Managed Agents.

**"An agent on Amazon Bedrock can be handed an image link."** Managed Agents on Amazon Bedrock does support vision, and it does so for all models, but base64 is the only source it accepts. A base64 source is image data encoded and embedded in the request. The other two source types that Claude defines, a URL reference and a Files API `file_id`, are not accepted there.

**"A request that fits on the Claude API fits on Google Cloud."** For Claude Models on Google Cloud (Google managed), that can be false. Vision is offered there through the Messages API for all models, under two conditions: the request size limit is lower than the Claude API's, and images must arrive as base64. A request carrying many product photos needs to be checked against the lower limit, and any URL or `file_id` sources in it need to be replaced with encoded data. These conditions belong to the Google managed offering. Claude Models on Google Cloud (Anthropic managed) is a separate platform.

**"On Microsoft Foundry only some models see images."** All models on Microsoft Foundry have vision through the Messages API, so a Foundry application that sends Messages API requests can include `image` content blocks whichever Claude model it calls.